Freelancers and contractors paid by US clients can get four IRS forms explained and filled with Claude: the SS-4, used for an employer identification number, the 1040-ES, used for estimated tax, the W-9 and the W-8BEN. The component that covers what each of these asks is `basicdocs-freelancer-us`, included in the Basic Docs plugin on the Claude marketplace. No form is handed in by the plugin, which states that it does not provide legal advice.